Mei's team already relies on her Agent Skill for release notes, and she plans to rewrite half of `SKILL.md`. What she needs to learn is whether the rewrite beats what the team has today, and editing in place would erase the thing she wants to compare with.

When improving an existing skill, Agent Skills evals (structured tests of a skill's output) use the previous version as the baseline, the run that results are compared against. Mei takes a snapshot before editing:

```
cp -r <skill-path> <workspace>/skill-snapshot/
```

Here `<workspace>` is the results directory kept alongside the skill. She then makes her edits and runs each test case twice. One run uses the revised skill and saves to `with_skill/outputs/`. The baseline run points at the snapshot and saves to `old_skill/outputs/` instead of `without_skill/`.